Ten minutes after launching an agent to refactor the scoring code of a bowling-alley system, a developer in Toronto realizes she set no spending limit. She would like to attach one now, in Canadian dollars. Neither is possible with a Claude Managed Agents session budget (beta header `managed-agents-2026-04-01`), which is the spend cap a session can carry.

Three rules govern it. It is create-only: a session gets a budget solely through the `POST /v1/sessions` request that creates it. USD is the only accepted `currency`. And spending is measured at list prices, which the field name `max_list_cost` reflects. For a capped run, she starts a new session whose cURL body includes the following, where `"2500"` is cents, meaning $25.00:

```json
"budget": {
  "type": "limit",
  "max_list_cost": { "amount": "2500", "currency": "USD" }
}
```